Webhooks, organization details and client docs each have a tool named for them in Mollie's toolkit for AI agents. The webhook tool is `CreateWebhook`, the organization tool is `GetOrganizationDetails`, and the docs tool is `GetClientDocs`. All three are listed under the Mollie MCP server on the Mollie plugin page in the Claude marketplace on claude.com.